A developer at a small tutoring company has built Zoom meetings into the firm's Mac app, and something broke overnight. Before she spends the afternoon stepping through code, she wants a short list of the usual causes to rule out.

The Zoom plugin, a partner-built Claude plugin in Anthropic's `anthropics/knowledge-work-plugins` GitHub repository, has that list. Its `meeting-sdk/macos` skill contains `RUNBOOK.md`, titled "Meeting SDK macOS 5-Minute Preflight Runbook", which opens with the instruction "Use this before deep debugging." It covers the integration surface, credentials, lifecycle order, event handling, cleanup, quick probes and a decision tree for a Zoom Meeting SDK integration on macOS.

The runbook describes itself as an operational convention that is recommended, not a required skill file. The entrypoint for the skill is `SKILL.md`.